**The Messages API is the sole listed home of message threads**

The Messages API is the one API listed as supporting message threads, the beta feature that keeps a Claude conversation on the server between requests. This holds on all four supported platforms: the Claude API, Claude Platform on AWS, Claude Models on Google Cloud (Anthropic managed) and Microsoft Foundry. Threads don't support Message Batches, where a request item with `thread` ends with an `invalid_request_error`, or token counting, where `thread` returns a 400 error.